**I keep forgetting to bump the version in `server.json` before tagging. Can the GitHub Actions job do it for me?**

Yes. The MCP Registry publishing workflow has an optional step that takes the version from the Git tag and writes it into `server.json`. Put it before the step that runs `./mcp-publisher publish`:

```yaml
- name: Set version in server.json
  run: |
    VERSION=${GITHUB_REF#refs/tags/v}
    jq --arg v "$VERSION" '.version = $v' server.json > server.tmp && mv server.tmp server.json
```

The first line strips the `refs/tags/v` prefix, so a tag such as `v1.0.0` yields `1.0.0`. The `jq` command sets the `version` field, writes the result to `server.tmp` and moves it over the original file. In the example workflows this step is commented out, so uncomment it to use it. The MCP Registry is still in preview.